**Q: Where do I upload my function's source code so Claude can execute it as a tool?**

Nowhere; a custom tool on Claude Platform contains no implementation. You describe it with three things: a name, a description and an input schema.

Execution is split between two parties. Claude asks to call the tool. Your code then runs it and returns the result. For a currency converter, you would give the tool a name, describe what it converts, and write an input schema covering the amount and the two currencies. When Claude requests a conversion, your application performs the calculation and sends the answer back for Claude to use. The function itself stays in your own codebase.